An AI use case rated APPROVED under one regulatory footprint may turn out CONDITIONAL, or prohibited, under a different one, because the rules differ materially between jurisdictions. For that reason, reasoning by analogy is ruled out when a deployment reaches a jurisdiction outside the footprint set in the practice profile: Claude should raise the point and triage again. This jurisdictional scope rule is written into use-case-triage, a skill of the ai-governance-legal plugin in Anthropic's claude-for-legal repository.